**Platform Help and Predictive Site Ranking compared**

Medidata's MCP Connector for Claude gives Medidata users a pair of tools, Platform Help and Predictive Site Ranking. The Claude marketplace summarizes the connector as clinical trial software and site ranking tools, and the two tools do different work.

| | Platform Help | Predictive Site Ranking |
|---|---|---|
| Stated audience | Users of Medidata | Intelligent Trials customers |
| Task | Querying Medidata's platform documentation | Predicting which clinical trial sites align with enrollment goals |
| Subject matter | Products like Rave EDC, Data Connect and Clinical Data Studio | Clinical trial sites |
| Result | Answers about products | A ranking of sites |

The first difference lies in the kind of question each tool handles. Platform Help deals with Medidata's own software: someone who wants an answer about Clinical Data Studio, Rave EDC or Data Connect uses it to query the platform documentation. Predictive Site Ranking looks at trial sites and estimates which of them fit a study's enrollment goals.

A second difference concerns who is named and when the tool applies. The listing describes Platform Help in terms of users generally and ties it to no stage of a trial. For Predictive Site Ranking it names Intelligent Trials customers and places the work during protocol planning.

Their inputs differ as well. Platform Help draws on documentation, whereas Predictive Site Ranking orders sites according to indication, past performance and various study criteria.